The latest Anthropic SDK sends API version `2026-10-21` by default, and it does so on requests routed through Amazon Bedrock as well. On the `bedrock-runtime` endpoint, Claude models numbered 4.6 or lower do not support that version. A request to one of them that carries `2026-10-21` can return a 400 error, so the SDK's default is a possible cause when those models reject a call.